Async tools on the Messages API are the option for an application that runs its own tool loop. They are distinct from async tools in Claude Managed Agents, the beta feature that you turn on for a session so that the agent keeps working and answering messages while its tool calls run. A developer who has written the tool loop in their own code should look to the Messages API version, not the Managed Agents one.